**Q: What are the rules for `ending_date` on plugin analytics, and what happens if I skip it and my pagination runs past midnight?**

On the Claude API's `GET /v1/organizations/analytics/plugins`, `ending_date` is the exclusive end of a date range, given as a UTC date in YYYY-MM-DD format. It is valid only alongside `starting_date`. It can be at most today, and at most 366 days after `starting_date`.

Omitting it defaults to today. That default is resolved once, when the first page is served, and reused for the rest of the pagination sequence, so crossing midnight UTC doesn't shift the window. Because the end is exclusive, `starting_date=2026-04-01&ending_date=2026-04-08` covers April 1 through April 7.